A Canopy user should be able to work from the keyboard. Creating an issue takes C, then Cmd+Enter to submit. Reaching the Board takes G followed by B; there the arrow keys step between cards, Enter opens one, and Escape closes the panel or a modal. M assigns the issue to oneself, / jumps to the filter input, Cmd+[ toggles the sidebar between collapsed and expanded, and ? shows the shortcuts reference. Each key is exercised in the keyboard navigation scenario of `prompts/canopy/BUILD_PLAN.md`, in the archived anthropics/riv2025-long-horizon-coding-agent-demo repository.